**Flexible schemas for structured data extraction with Claude on Amazon Bedrock**

Structured data extraction with tools usually starts from a dedicated schema, meaning a detailed JSON schema written for one particular extraction task. A project with many extraction tasks ends up with many large schemas, and writing and managing them becomes a constant chore.

The Claude Academy course "Claude with Amazon Bedrock" teaches an alternative called the flexible schema approach. The developer creates a single generic tool named `to_json` that accepts an object of any structure. The description of the desired data then moves out of the schema and into the prompt, where it is written as plain text.

What makes the tool generic is its input schema. In the Python tool spec, `"json"` is set to type `"object"` and `"additionalProperties"` is set to `True`:

```python
"json": {
    "type": "object",
    "additionalProperties": True
}
```

Allowing additional properties is the key setting, since it lets the tool accept any JSON. The same `to_json` tool can therefore serve one extraction task today and a differently shaped one tomorrow.

The approach involves a trade-off. Output from the flexible tool is not quite as good as output from a dedicated schema. It is still high-quality JSON, and it takes much less setup to obtain. The course puts rough numbers on the exchange: about 90% of the quality for 10% of the setup work. That ratio suits most cases where structured data is needed and the overhead of schema management is unwelcome.